**Q: I'm new to agents. In the Claude Cookbook LlamaIndex example with five cities, how does a question end up at the right Wikipedia page?**

Routing happens in two steps. The "Multi-document agents" notebook (Python, published March 2, 2024) builds retrieval-augmented generation (RAG) with one LlamaIndex `ReActAgent` per city: Toronto, Seattle, Chicago, Boston and Houston. Its LLM is Claude Opus 5.5 (`claude-opus-5-5`).

First, a top-level query engine picks one city agent. Each agent is wrapped in an `IndexNode` with a short description, collected in `objects`:

```python
vector_index = VectorStoreIndex(
    objects=objects,
)
query_engine = vector_index.as_query_engine(similarity_top_k=1, verbose=True)
```

Second, the chosen agent picks one of its own tools: `vector_tool` for retrieving specific context, or `summary_tool` for summarization questions. Each node's description says not to use that index for analyzing multiple cities.